**Timeline: The Life of a Zoom Video SDK Virtual Microphone**

The Zoom plugin in Anthropic's knowledge-work-plugins repository shows a C++ class, `VirtualMic`, that sends custom audio with the Zoom Video SDK for Windows. Its header includes `zoom_video_sdk_interface.h`, uses the `USING_ZOOM_VIDEO_SDK_NAMESPACE` macro, and derives the class from `IZoomVideoSDKVirtualAudioMic`. Four overridden callbacks mark the stages of its life.

**Stage 1, initialization.** The SDK hands over an `IZoomVideoSDKAudioSender*`, the object that accepts audio, and the class keeps it:

```cpp
void VirtualMic::onMicInitialize(IZoomVideoSDKAudioSender* sender) {
    std::cout << "VirtualMic initialized" << std::endl;
    m_sender = sender;
}
```

**Stage 2, start.** `onMicStartSend()` opens the PCM file in binary mode when a file has been set. It then raises a `std::atomic<bool>` flag named `m_sending` and launches a `std::thread` that runs the send loop.

**Stage 3, sending.** Audio from a file, text-to-speech or a generator, in 16-bit 32000 Hz PCM, goes out through `IZoomVideoSDKAudioSender::send()`. In the overall injection flow this call follows `onMicInitialize()`, and it is the step after which participants hear the sound.

**Stage 4, stop.** `onMicStopSend()` lowers the flag, joins the thread and closes the file.

**Stage 5, teardown.** The stored pointer is dropped:

```cpp
void VirtualMic::onMicUninitialized() {
    std::cout << "VirtualMic uninitialized" << std::endl;
    m_sender = nullptr;
}
```

When the object itself is destroyed, its destructor repeats part of stage 4 by clearing the flag and joining the thread if it is still joinable.